Retention policies remove content quietly as far as three deletion activity types are concerned. When an organization's policy deletes a published artifact, a project or a chat, a search of the Claude Compliance API Activity Feed turns up no matching deletion activity for it. The content may be gone even though that search came back empty. The types that stay unrecorded in this case are `claude_published_artifact_deleted`, `claude_project_deleted` and `claude_chat_deleted`.